Every time a veterinary clinic network changes the key for its appointment system, someone has to remember to update the copy that Claude relies on in Slack, and last month nobody did. The engineer who owns the integration wants software to do this job.

A Claude Tag Bundle can hold credentials for outside services, such as an appointment or billing API, so that Claude can work with those services from Slack. The Claude Tag API lets the organization's own systems add those credentials and rotate their secrets. The process that issues a new appointment-system key can therefore also send it to the Bundle.

The Claude Tag API is in beta, under the beta header `experimental-claude-tag-2026-10-21`, and only Claude Enterprise organizations can use it.